A bootcamp graduate is writing his first example notebook and needs it to reach the Claude API. His instinct is to paste his secret key into the first cell. Claude Cookbooks (anthropics/claude-cookbooks) handles keys another way, and its CLAUDE.md lists this first among its key rules.

The key lives in a `.env` file, created during setup with `cp .env.example .env` and edited to hold `ANTHROPIC_API_KEY`. That file must never be committed. Code loads it with `dotenv.load_dotenv()` and then reads the key through `os.environ` or `os.getenv()`:

```python
import os
import dotenv

dotenv.load_dotenv()
api_key = os.getenv("ANTHROPIC_API_KEY")
```

Order matters in this pattern: the call to `dotenv.load_dotenv()` comes first, and the key is accessed afterward. Written this way, the notebook contains only the variable's name, and the key itself stays in the uncommitted `.env` file.